**Why does `stream: true` blow up in the Claude Ruby SDK?**

*I assumed streaming was just a flag, so I added `stream: true` to `client.messages.create`. Now I get an `ArgumentError`. Is my client misconfigured?*

The error comes from the method you chose. In the Claude API Ruby SDK, `client.messages.create(..., stream: true)` raises `ArgumentError`, because `create` is not the streaming path. Drop the flag and move your parameters to the dedicated method, `client.messages.stream`:

```ruby
stream = client.messages.stream(
  model: :"claude-opus-5-6",
  max_tokens: 64000,
  messages: [{ role: "user", content: "Describe a lighthouse" }]
)

stream.text.each { |text| print(text) }
```

That call returns a stream object, and iterating over `stream.text` gives you the reply text as it arrives.